**`GOOGLE_APPLICATION_CREDENTIALS` and Claude Code**

`GOOGLE_APPLICATION_CREDENTIALS` is an environment variable that names a file. When it is set and Claude Code uses Claude Models on Google Cloud (Anthropic managed), Claude Code uses that file and ignores your Application Default Credentials sign-in. This holds even when a reply comes back. To return to your sign-in, exit Claude Code, run this command in the same terminal, and start Claude Code again:

```bash
unset GOOGLE_APPLICATION_CREDENTIALS
```